**I assumed Anthropic's finance plugins for Claude were only for bankers and research people. Is there anything for fund accounting?**

They reach fund accounting work too. Anthropic's open-source financial services plugins for Claude include a fund administration add-on. With it, Claude reconciles the general ledger and traces breaks, which are the mismatches a reconciliation turns up. It prepares accruals and roll-forwards, writes variance commentary, and ties out NAV (net asset value).

Like the other add-ons, fund administration builds on the core financial analysis plugin, which supplies the shared tools and data connectors. Add financial analysis from the Financial Services marketplace first, then fund administration. A NAV tie-out or reconciliation that Claude produces should still be reviewed by a qualified professional before it is used in decision-making.